A second-year chemistry student compares notes with a friend who attends a different university. Both use Claude for their coursework, yet the friend describes an option that the student can't find, and the student wonders whether something is broken.

Both students are using Claude for Education, which is Claude accessed through a university-sponsored account. The two experiences can differ because each university may customize certain features or apply specific policies of its own. A general description of Claude for Education therefore may not match exactly what one campus offers.

The people to ask are in the university's IT department, which can provide the institution-specific guidelines. The chemistry student should check there to learn which features and policies apply to the account, and should not assume that the friend's setup applies too.